A game studio uses Claude for character dialogue, for bulk quest translation and for its engineers' coding work. The dialogue lead has been subtracting rough guesses from the studio-wide total to isolate his own costs.

Filters in the Usage and Cost Analytics API do this properly. Both `GET /v1/organizations/analytics/usage` and `GET /v1/organizations/analytics/cost` can be narrowed with `products[]`, which takes `messages_api`, `message_batches_api` or `managed_agents_api`. They can also be narrowed with `api_key_ids[]` or `workspace_ids[]`, provided the projects are already separated that way. A `products[]` total should be checked against an unfiltered one, since the filter drops rows that have no product.

If dialogue shares a key and workspace with other projects, the key and workspace filters can't isolate it. Giving each project its own API key or workspace is then a prerequisite for measuring its spend.